**Matching the egress test to where the runner lives**

Where a self-hosted Claude Code runner is deployed decides which egress test targets apply. A runner installed straight on a VM has no separate node or host to list. Outside Kubernetes, there is no Kubernetes API to probe. The local SSH test is skipped in pods, in containers, and on VMs lacking an SSH server. For these cases, `egress-check.sh`, the egress check script for the self-hosted Agent Proxy (public beta), takes the word `none` in `NODE`, `KUBE_API`, and `LOCAL_SSH` respectively.